An audiobook publisher on the Build tier generates blurbs in bulk with both Claude Sonnet 5.6 and Claude Haiku 5.5. The developer set up a request counter per model, copying numbers from the Messages API limits, and wants to know if that is right for bulk submissions.

For the Claude Message Batches API, it isn't. That API has its own set of rate limits, shared across all models, including a requests per minute (RPM) limit to all API endpoints:

| Usage tier | RPM |
| --- | --- |
| Start | 1,000 |
| Build | 2,000 |
| Scale | 4,000 |

The publisher needs one counter capped at 2,000 RPM, whichever model a batch uses. A separate limit covers how many batch requests, the individual parts of a Message Batch, can be in the processing queue at once.